**Q: I found 2607:6bc0::/48 in an old network config with no comment next to it. Is that related to Anthropic?**

Yes. `2607:6bc0::/48` was Anthropic's IPv6 address range at the time of the Claude Cookbook's Retrieval Augmented Generation guide, published July 2, 2024. It appeared in that guide's evaluation output, where the answer generated by Claude 3 Haiku matched the reference answer exactly and the judge, Claude 3.5 Sonnet, marked it correct.

The value is dated to July 2024. Check that it is still Anthropic's current range before you keep it in a live configuration or copy it into a new one.